**Q: Overnight we push thousands of prompts through batches on the Claude API. Some get refused. How do we pick those out and give them another shot?**

Start with the results of the finished batch, because that is where the refused requests are identified. Go through the results and collect each request that was refused. Then build a second batch containing those requests and send it to another model. The work stays in batch form the whole way through: the first batch produces results, your code filters them for refusals, and the follow-up batch carries the refused prompts to a different model. Claude Platform's example "Retrying refused batch requests" walks through this sequence with a sample and its result.